**Q: Many threads, one JSON results file. How does the Claude API orchestration-mode example write to it safely?**

That example runs subagents in parallel and stores their results in a journal file keyed by prompt hash. Its Python function `journaled(prompt, compute)` serializes writes with a lock, because the fan-out writes from many threads:

```python
_journal_lock = threading.Lock()

with _journal_lock:
    journal = _load_journal()
    journal[key] = result
    temp = f"{JOURNAL_PATH}.tmp"
    with open(temp, "w") as file:
        json.dump(journal, file)
    os.replace(temp, JOURNAL_PATH)
```

Inside the lock it first reloads the file with `_load_journal()`, picking up entries other threads saved. It then dumps the updated dict to a `.tmp` file and swaps that into place using `os.replace`, which is atomic on both POSIX and Windows.